The head of engineering at a furniture-assembly help app tells a junior admin, "Stop and call me before anything permanent." The junior needs a visible marker for that moment while connecting a Google Cloud KMS key to Claude.

A checkbox provides it. During setup of a customer-managed encryption key (CMEK), both products ask you to confirm that you have read the CMEK documentation, and both place that confirmation in the irreversible step.

On Claude Platform, the checkbox arrives while attaching the key to a workspace: you click **Save**, select the checkbox, then click **Confirm**. On Claude Enterprise, it arrives while adding the key: you enter a **Display name**, select **Google Cloud KMS**, select the checkbox and click **Continue**, then paste the resource name and click **Add**. After either step, the key can't be removed or replaced.